A planned rotation of the Access Transparency log's signing key (beta, Compliance API) is announced ahead of time. The new key enters Anthropic's published key fingerprints table at least 30 days before it signs its first checkpoint, and during that time it is also listed in `log_keys`, the array from `GET /v1/compliance/transparency_log/keys`. If you maintain your own verifier, add the replacement key's fingerprint and its switch date (the day signing moves to it) before that date arrives.